Refusing "unverified API or behavior claims" is an instruction written into one skill of the Cypress plugin in Claude's marketplace. That skill has Claude look up and extract Cypress information from official documentation, namely docs.cypress.io and cypress.io, and it directs Claude to favor the LLM markdown under the `/llm/*` path. The skill carrying these rules is `cypress-docs`.